In an interior-design chat on Claude Haiku 5.5, the first few messages are quick questions about room size. The developer has Claude answer those without reasoning and plans to dial up how hard it works later in the same chat, once the customer asks for a full layout.

The plan runs into the effort limit on turning off thinking in the Messages API. Several Claude models turn off thinking only at `high` effort or lower, and on those models effort can't change partway through a conversation. Claude Haiku 5.5 and Claude Opus 5 (with `disabled`) and Claude Sonnet 5.5 (with `between_tools`) carry the `high` ceiling. The "Thinking types by model" reference in Thinking configuration names the affected models.

The developer should therefore choose one effort level, no higher than `high`, when the chat begins, and test that it suits both the quick questions and the layout.